# Environment changes when moving the `anthropic` Python SDK from 0.x to 1.x

Version 1.x of the `anthropic` Python SDK, the client library for the Claude API, has a minimum interpreter version of Python 3.10. A project that still declares or tests Python 3.9 usually records that floor in several places: `requires-python = ">=3.9"` in the manifest, trove classifiers (the PyPI metadata strings that list supported versions), a `3.9` entry in the CI matrix, tox or nox environments, and a `python:3.9` base image. All of them have to be raised for the upgrade. Dropping an interpreter version is a decision for the project's owners, so it is best proposed as a separate change.

Staying on Python 3.9 causes no immediate failure. On that interpreter `pip` continues to resolve the final 0.x release of `anthropic`, and existing code keeps running until the project moves to a newer Python.

The requirement itself is rewritten in whatever style the file already uses:

| Existing style | 1.x requirement |
|---|---|
| Range | `anthropic>=1,<2` |
| Compatible release | `anthropic~=1.0` |
| Poetry caret | `^1.0` |
| Exact pin | `anthropic==<latest 1.x>` |

The lockfile is then regenerated with the project's own tool: `uv lock`, `poetry lock`, `pip-compile` or `pipenv lock`.

Two parts of the environment need no attention. The extras are still spelled `anthropic[bedrock]`, `anthropic[vertex]` and `anthropic[aiohttp]`, and the SDK continues to work with both Pydantic v1 and Pydantic v2.